**Finding a finished subagent's ID and transcript (Claude Agent SDK)**

To learn which subagent just finished and where its transcript is, read the input that the Claude Agent SDK passes to a `SubagentStop` hook callback. The ID arrives as `agent_id` and the transcript location as `agent_transcript_path`; a third field is `stop_hook_active`. Python code reads them as keys of `input_data`. TypeScript code reaches the same fields by first casting the input with `input as SubagentStopHookInput`, a type imported from `@anthropic-ai/claude-agent-sdk`.

```python
async def subagent_tracker(input_data, tool_use_id, context):
    print(f"[SUBAGENT] Completed: {input_data['agent_id']}")
    print(f"  Transcript: {input_data['agent_transcript_path']}")
    print(f"  Stop hook active: {input_data.get('stop_hook_active')}")
    return {}
```